Projects in claude.ai bundle related chats with custom instructions, knowledge base content, and attached files or text documents. Anthropic's Compliance API exposes them to Claude Enterprise organizations through four endpoints: List projects, Get project details, List project attachments, and Get project document content. These endpoints also return projects in the new projects experience, in which Claude runs the work in remote sessions. Calls need a Compliance Access Key with the `read:compliance_user_data` scope.